Some websites respond with the header value `DENY` or `SAMEORIGIN` and have no `frame-ancestors` directive. When an MCP App tries to show such a site in an `<iframe>` inside its view in Claude, the view opens and the site fails to load. A developer who opens the developer console on the Claude page recognizes this combination by an error that names `X-Frame-Options`, the header that carries those two values.